# Domain claiming in Claude Enterprise

Domain claiming is a process that an admin of a Claude Enterprise organization starts. Once it begins, every personal Claude account tied to the company's email domain (for example, @yourcompany.com) is set to close. A personal account here means one on the Free, Pro, Max, or Ultra plan.

## Which accounts are covered

The claim reaches only accounts on the organization's verified domain, meaning the work email address. Someone who also has a separate Claude account under a Gmail or Yahoo address keeps that account unaffected.

## How account holders find out

Each affected person receives two notices: an email and a notification inside the product. They state a deadline for deciding what happens to the account's data. That deadline falls at least 30 days after the date the admin initiates the claim.

The in-product notice is a banner across the top of Claude, shown on the web and in Claude Desktop, with the title "Choose what happens to your personal data." Its "See options" control opens the choice. The banner shows in the personal account, and people who have already joined the organization see it there too.

## The choice

Keeping the personal account alongside the Enterprise workspace is not possible, because personal accounts on a claimed domain can't coexist with it. Two options remain:

- **Bring what you can** carries existing data into the organization's Enterprise workspace, though some items stay behind. It isn't offered where the organization has turned on HIPAA readiness or customer-managed encryption keys (CMEK).
- **Start fresh** moves nothing, and the personal account closes.

Neither decision can be reversed. Data transferred to the organization's workspace can't return to a personal account, and Start fresh has no undo.